# Trading response time for thoroughness

A developer using the Claude API can ask for more thorough analysis at the price of a longer wait. The available levels run from `low` through `medium`, `high` and `xhigh` up to `max`. Added thoroughness at the upper levels is a possibility, not a guarantee. The level is set in the `effort` field of the `output_config` object, an optional body parameter that also appears on the beta `POST /v1/messages/count_tokens` endpoint.

```json
{"output_config": {"effort": "xhigh"}}
```